`sandbox.network.allowedDomains` is a Claude Code setting that pre-allows domains for outbound traffic from sandboxed commands. The sandbox doesn't prompt for a domain on this list. Its value is an array of strings, and each string is a domain, a wildcard pattern, or an IP literal, optionally followed by a `:port` suffix. The key is unset by default, in which case your permission mode decides what happens to each new host.

```json
{
  "sandbox": {
    "network": {
      "allowedDomains": ["github.com", "*.npmjs.org"]
    }
  }
}
```